**New commits that never reach Claude Code plugin users**

When a maintainer pushes commits to a marketplace plugin and users keep running the old code, a fixed version string is one thing to check. Claude Code keeps each user's cached copy until the version changes, so a plugin stuck at `"version": "1.0.0"` delivers nothing new however many commits land. There are two fixes: raise `version` with every release, or leave it out. Neither rule governs an in-place load from a marketplace added by local path, nor an install that comes from a `command` source.